The kind of credential a developer holds determines where it goes when authenticating to the Claude API from C#. Someone with a Developer API key assigns it to the `ApiKey` property of `AnthropicClient`. Someone with an access token, such as a token that Workload Identity Federation has issued, assigns it to `AuthToken`. These are the Anthropic C# SDK's options for supplying a credential yourself.